**Why Zoom Phone routing field names may not match**

A developer comparing older Zoom Phone call handling code with the documentation may find that the routing fields carry different names, and sections of the docs differ in this respect too. The API's enum values (fixed sets of allowed choices) and action values are another moving part, since they may evolve. The partner-built Zoom Plugin for Claude records both cautions in its phone skill's `call-handling-patterns.md` and calls them drift watchpoints.